**A client must send its key unchanged for vaulting to work**

Whether a command-line tool or SDK can use a vaulted key in Claude Managed Agents depends on what it does with the value. A client that reads an environment variable and puts the value into the request as is, like a `curl` command run from the `bash` tool that copies it into a header, is a fit. A client that doesn't send the secret verbatim is not. For clients that qualify, use an `environment_variable` vault credential, keeping in mind that it is not yet supported in self-hosted sandboxes.